Tomás, a sixth-grade teacher with ten minutes before class, asks for a quick ratio check. He wonders whether the standards lookups can be skipped to save time, or whether he will have to scroll past pages of database output.

With the Learning Commons Knowledge Graph connector connected, the k12-check-for-understanding skill from anthropics/k12-teacher-skills allows no skipping: "Calling the KG when connected is mandatory." The skill builds a 1–3 item formative check for a math standard, and it requires every Knowledge Graph call to run before any item is designed. Those calls resolve the standard and retrieve its learning components, progression and misconceptions. As for the scrolling, the skill tells Claude that no raw results should reach the chat.